A support engineer at a fitness coaching startup needs a debug button that prints who the user is, who else is present, details of the meeting and which library version is loaded. The product embeds calls with the Zoom Meeting SDK Web Client View, a callback-based API exposed on the global `ZoomMtg` object.

Four methods answer those questions, according to the Client View skill in the Zoom plugin for Claude:

```javascript
ZoomMtg.getCurrentUser({
  success: (res) => console.log(res.result.currentUser)
});

ZoomMtg.getAttendeeslist({});

ZoomMtg.getCurrentMeetingInfo({
  success: (res) => console.log(res)
});

ZoomMtg.getWebSDKVersion({
  success: (version) => console.log(version)
});
```

`getCurrentUser` places the user at `res.result.currentUser`. `getAttendeeslist` gets all attendees, and its name is spelled with a lowercase "l" in "list". `getCurrentMeetingInfo` returns meeting information to its `success` callback, and `getWebSDKVersion` passes the SDK version to its own.